**Q: Our Java settings screen lets users toggle thinking and choose an effort level separately for Claude Opus 5. Are there combinations I should block?**

**A:** Block two of them. In the Claude API Java SDK, Claude Opus 5 accepts `ThinkingConfigDisabled` (the config that turns thinking off) only when effort is `HIGH` or lower. With thinking disabled, the outcomes are:

- `LOW`, `MEDIUM` or `HIGH`: accepted.
- `XHIGH` or `MAX`: the API returns a 400.

So when a user picks `XHIGH` or `MAX`, keep thinking on by omitting `.thinking(...)` or sending `ThinkingConfigAdaptive`, which are equivalent on Claude Opus 5. Effort itself is set like this:

```java
.outputConfig(OutputConfig.builder().effort(OutputConfig.Effort.XHIGH).build())
```

The rule is specific to Claude Opus 5. Claude Opus 5.6, Claude Sonnet 5.6 and Claude Opus 5.5 reject `ThinkingConfigDisabled` at every effort.